**Design note: standard Claude Code setup for our repositories**

**Goal.** Each repository should be ready for Claude Code after one session, and our recurring requests should be available as commands.

**Repository setup.** The first person to open a session runs `/init`, which produces a starter `CLAUDE.md`, and follows it with `/memory` to refine the result. A repository that already contains an `AGENTS.md` skips both. That person also configures the MCP servers the project needs through `/mcp`, sets approval rules through `/permissions`, and asks Claude to create whichever subagents the team wants. Subagents take on side tasks that Claude delegates.

**Custom commands.** Most commands included in Claude Code are built in, meaning their behavior is coded into the CLI. The rest are bundled skills or bundled dynamic workflows. A bundled skill is a prompt handed to Claude, while a bundled dynamic workflow spreads work over many subagents and runs in the background. The route for adding our own commands is to write skills, and ours will work just as the bundled skills do.

**Small skills, combined.** We will keep each skill narrow, since the terminal prompt accepts several skills at the start of one message:

```
/skill-a /skill-b do XYZ
```

Claude Code loads both skills here and hands the trailing text, `do XYZ`, to each of them as arguments.

**Constraint.** No more than six skills can be chained in a message, so any routine we define has to fit within six.